Several people at a marketing agency message their administrator, Ruth, within the same hour to say that Cowork seems to be gone. She shares admin duties with two colleagues and wants to know whether one of them turned it off for everybody.

The compliance activities feed in the Claude API records that event. The `OrgCoworkDisabled` activity, whose type is `org_cowork_disabled`, means that Cowork was disabled for the organization. Ruth can request only those records:

```
GET /v1/compliance/activities?activity_types[]=org_cowork_disabled
```

Each result includes an `actor` and may include `created_at`. This type concerns Cowork itself; narrower changes have their own types, such as `org_cowork_browser_pane_disabled` for the in-app browser. Because a page can hold fewer results than `limit` while `has_more` is `true`, she should page until `has_more` is `false`.